Competitor intelligence is one of the areas that a local search plugin on the Claude marketplace says its tools span, and two tool names refer to competitor reports directly. The plural form is `getLocalFalconCompetitorReports` and the singular form is `getLocalFalconCompetitorReport`. Neither starts with `list`, so the ending is what tells them apart. Both are tools that Local Falcon provides to Claude.